**Our tool registry insists on a schema per tool. What do I register for computer use?**

I believed every tool on the Claude API needs input definitions written by us.

**Answer:** This one doesn't. The computer use tool is schema-less from your side: its input schema is built into Claude's model, so you don't provide it and can't modify it. Let the registry emit the bare entry:

```json
{"type": "computer_toolset_20260801"}
```

That entry gives Claude 17 member tools such as `screenshot` and `left_click`. Your work is the execution side, in four parts: a display for Claude to interact with, handlers for each action, code that extracts and runs tool calls from responses, and an agent loop. The Python and TypeScript SDKs also offer a computer toolset class, in beta.